`claude-opus-5-5` is a model without the data retention requirement that blocks several others on the Claude API. Claude Fable 5, 5.1 and 5.2, Claude Mythos 5, 5.1 and 5.2, and Claude Opus 5.6 (unless the organization is authorized) return a 400 on every request when the organization is set to zero data retention (ZDR) or to retention below 30 days. The payload plays no part in the error. Changing the model avoids it:

```json
{"model": "claude-opus-5-5"}
```

Turning retention on is the other path, and that is the user's choice to make.